`--continue` is a flag for `claude remote-control` in Claude Code that restores one session after you stop the Remote Control server. Run it in the same directory:

```
claude remote-control --continue
```

Only the session that the server started with comes back, and the command exits once that session ends. The flag remains usable for about four hours after the server stops. When the current directory holds no record, Claude Code takes the newest record from the repository's other git worktrees.